# Reading the shell command before it runs

A script that needs to inspect a shell command before Claude Code executes it should parse JSON from standard input and take the value at `tool_input.command`. With `jq`, a Bash script can extract it in one expression:

```bash
jq -er '.tool_input.command // ""'
```

Given input such as `{ "tool_name": "Bash", "tool_input": { "command": "rm -rf /tmp/build" }, ... }`, that expression yields `rm -rf /tmp/build`. The JSON reaches the script because it is registered as a command hook on the `PreToolUse` event, which hands over the tool input on stdin.